Ten minutes after pasting her exported context from another AI assistant into Claude, a podcast producer sees no change in what Claude has saved and considers doing it all again. Her Settings show "Generate memory from chat history," so she is on Claude's legacy memory experience.

Ten minutes is well inside the expected window. In the legacy experience, updated memory appears within 24 hours once the import is complete. When she clicked "Add to memory," the text was submitted for Claude to extract key information and store it as individual memory edits, and she can review those by clicking "Manage edits."

Memory imports are experimental and still in active development, so Claude may not always successfully incorporate imported memories. They aren't currently available for Enterprise plans on the legacy memory experience.